**Q: After I run `/financial-statements` from Anthropic's finance plugin, what is Claude instructed to do first, and what comes next?**

The workflow of the financial-statements skill, in the finance plugin of Anthropic's knowledge-work-plugins repository, opens with three steps in this order:

1. **Gather financial data.** The skill tells Claude to pull figures from a connected ERP or data warehouse, or to ask you for them if nothing is connected.
2. **Generate the income statement.** It is presented in a standard multi-column format.
3. **Run variance analysis.** For each line item, Claude is told to calculate and flag material variances, meaning differences significant enough to require investigation.

Qualified financial professionals should review the resulting statements before they are used in reporting or filings.